**The `skills` directory in a Claude Code plugin**

A `skills` directory in a plugin project is how a Claude Code plugin ships skills. It follows a file structure similar to the `.claude` directory: each skill gets its own folder, and each folder contains a `SKILL.md` file. For a skill called `accessibility-audit`, the layout looks like this:

```
skills/
  accessibility-audit/
    SKILL.md
```

Once the plugin has been distributed to a marketplace, other users can discover it and install it into Claude Code for themselves.